Marisa, an operations analyst, has started drafting a three-page brief just to ask Claude for a sales spreadsheet, spelling out every column width and cell style. She wonders whether that much detail is required.

It is not, when the request uses Anthropic's document skills, the packaged Excel and PowerPoint expertise that Claude loads through the beta Messages API. The Claude Cookbook tutorial "Introduction to Claude Skills" (October 14, 2025) shows one-line Python prompts, since the skill takes care of the complexity:

```python
# Excel (xlsx skill)
prompt = "Create a quarterly sales report Excel file with revenue data and a chart"
# PowerPoint (pptx skill)
prompt = "Create an executive summary presentation with 3 slides about Q3 results"
```

A longer prompt still has its place. When Marisa needs particular categories, formulas or formatting, she lists those requirements to gain more control over the result.